Benedikt is a junior accountant asked to read a summary of his employer's crypto activity before a rules meeting. He wants to know how the file is laid out so he can find things quickly.

The file is `transaction_profile.txt`, defined by the `tres-erp-rule-suggestions` skill in the TRES Finance plugin for Claude Code. It is optional and is skipped if the user says so. When it exists, it has six sections, each listing transaction counts:

```
WALLETS (N unique):
  <platform>:<identifier> (<name>) | X txs

TAGS (N unique):
  TAG_NAME: X txs

ASSET CLASSES (verified):
  Asset Name: X txs

ASSET CLASSES (unverified):
  Asset Name: X txs

FINANCIAL ACTIONS:
  action_type: X

WALLET x ASSET CLASS:
  <wallet> → Asset1 (X), Asset2 (Y)
```

Verified and unverified asset classes sit in separate sections. The last section shows Benedikt which assets each wallet handled, with a count beside each asset.